Claude Fable 5.1 (`claude-fable-5-1`) is stronger than Claude Fable 5 at long-running agentic coding, knowledge work with documents, spreadsheets and slides, multistep research, vision, long-context retrieval and computer use. It also adds four features: `effort` set per message, turn-scoped system messages using `clear_at`, progress updates through `thinking.display: "updates"`, and content provenance. The per-token price and tier stay the same as Claude Fable 5.